Seconds is the expected rebuild time for the Docker image of Anthropic's computer use demo when only source code has changed, and the reason is that the `requirements.txt` layer has its own cache. Building cold is much slower and runs to several minutes, spent on apt, LibreOffice and compiling Python through pyenv. Both estimates are the claim of the `verify` skill, kept in the computer-use-demo directory of the claude-quickstarts repository on GitHub.